# FAQ for a budget review: Claude model prices and access

**Which models should a new budget assume?**
Plan around the latest models where possible: Claude Fable 5.2, Claude Opus 5.6, Claude Sonnet 5.6 and Claude Haiku 5.5. Each offers a 1M-token context window and 128K tokens of max output. Older models might still be available, but they are not the recommended default.

**What are their base prices?**
Per million tokens (MTok), input then output, Claude Fable 5.2 is $8 and $40, Claude Opus 5.6 is $4 and $20, and Claude Sonnet 5.6 is $2 and $10. Claude Haiku 5.5 is priced from $0.10 and from $0.50, so those two figures are starting points.

**Does staying on an older 1M-context model save money?**
Not at base prices. Claude Fable 5.1 and Fable 5 cost $10 / $50. Claude Opus 5, 4.8, 4.7 and 4.6 cost $5 / $25, and Claude Sonnet 4.6 costs $3 / $15. Claude Opus 5.5 ($4 / $20) and Claude Sonnet 5.5 and Sonnet 5 ($2 / $10) only match the latest model in their line. All of these have the same 1M / 128K limits.

**Can we add a Claude Mythos model to the plan?**
Only with verification. Claude Mythos 5.2, Mythos 5.1 and Mythos 5 have limited availability: they are open solely to organizations verified through Anthropic's verification programs, such as the Cyber Verification Program. An organization requests access by applying to the program that covers its use case. Mythos 5.2 costs $8 / $40 per MTok, the two earlier versions cost $10 / $50, and all three have a 1M window and 128K output.